**What Go code can do with memory versions in a Bedrock memory store**

Three operations are available on memory versions in a Bedrock memory store when using anthropic-sdk-go: fetching one, listing them, and redacting one. They use endpoints under `/v1/memory_stores/{memory_store_id}/memory_versions` and are grouped in the beta service `client.Beta.Bedrock.MemoryStores.MemoryVersions` as `Get`, `List` and `Redact`. Methods named `New`, `Update` and `Delete` don't exist there. Those three names appear on the sibling service `client.Beta.Bedrock.MemoryStores.Memories`, which acts on the memories themselves.

```go
versions := client.Beta.Bedrock.MemoryStores.MemoryVersions
// versions.Get, versions.List, versions.Redact
```